Pull requests at a crossword publisher cover everything except the team's Claude API setup, which two developers create by pasting long HTTP commands from a chat thread. They already work in Claude Code all day and want that setup reviewed and tracked like any other file.

The `ant` CLI suits this. Anthropic launched it on April 8, 2026 as a command-line client for the Claude API. It enabled three things: faster interaction with the Claude API, native integration with Claude Code, and versioning of API resources in YAML files.

The YAML support answers the review problem, because resources described in files can sit in the repository with the rest of the publisher's code. The terminal client replaces the pasted commands, and the Claude Code integration matches the tool that the developers already use. The CLI quickstart is the starting point.